**Q: I only wanted to install someone else's plugin in Claude Code, and I got `An npm plugin source must name a registry package`. Can I fix this on my end?**

The fix belongs to whoever owns the marketplace, the catalog that lists the plugin. Claude Code refused the `package` value in that plugin's `npm` source entry, so the entry has to change. Report the message to the marketplace owner; it names the refused value and the reason.

If you do own the marketplace, you have two options:

* Change `package` to an accepted value, meaning a registry package (`name` or `name@version`) or a link to a tarball file.
* Switch the entry to a `github`, `url`, or `git-subdir` source, which are the source types for a plugin in a git repository.